**Spotting user deletions in a project list**

Detecting that a user deleted a claude.ai project works for only one kind of project if the check relies on a marker in the list. In the Claude Enterprise Compliance API, a deleted project from the new projects experience (one conversation coordinated by Claude) leaves no entry to inspect, because the project and its files are no longer returned and its sessions are deleted too. A deleted classic project, the chat-bundling kind, stays listed, and the marker it carries is `deleted_at`.